Henrik maintains a museum's web tools, all built with a bundler his team chose years ago. He is asked to add an exhibit map that an AI assistant can display, and every sample he has seen packs the whole page into one HTML file using a different build tool. He wonders whether he must switch.

He doesn't have to. For MCP Apps, the interactive UIs served through the Model Context Protocol, Vite with `vite-plugin-singlefile` is a convenience that bundles the UI and its assets into a single HTML file. It is optional. Henrik can use any bundler, or serve unbundled files, provided he configures CSP (Content Security Policy).

That condition exists because the UI resource is rendered in a secure iframe with a deny-by-default CSP configuration. If Henrik keeps his CSS and JS as separate files, he configures CSP for them. If he bundles them into the HTML, he avoids that step.